**Q: Same-target rivals in asset-comps: anything extra?**

Three things. The asset-comps skill, in Anthropic's anthropics/life-sciences repository, ranks competitors by threat level, and Level 1 receives exhaustive coverage in its Research phase. For Level 1 same-target competitors, the phase also covers how their mechanism differs from that of the subject asset (the asset they are compared against), a competitive threat assessment, and timeline risk, meaning who is ahead. These come on top of what all Level 1–2 competitors receive, such as efficacy numbers for each pivotal trial, safety incidence rates, and dosing and route.